In normal mode, used when the exam is 4 or more weeks away, the study-plan skill of Anthropic's claude-for-legal Law Student plugin weights subjects by weakness, giving weak subjects ~2x the hours of strong ones. It schedules day by day, stating which subject, which method and how long, and it leaves slack for the student's actual life.